**Q: Why does `/claude-api build-eval` keep telling me what it would pick? I expected neutral questions.**

The interview leads with a recommendation on purpose, because reacting to "here's what I'd do, OK?" is much easier than answering an open question from scratch. For each decision put to you through the `AskUserQuestion` tool, the assistant's pick is listed first and labelled "(Recommended)". That design serves two kinds of user. Someone who trusts the defaults can click through in seconds. Someone who disagrees can override at the exact point they care about and accept the rest. The recommendation is not binding, and it doesn't replace your approval: the eval's inputs and its grading method each still wait for a clear written yes from you.